# Design note: two exposures when Claude Code runs in a JetBrains IDE

Claude Code's JetBrains integration has a network exposure and a file-editing exposure, and each has its own control.

**Network.** The plugin's local MCP server, named `ide`, speaks unencrypted `ws://` on an OS-assigned ephemeral port that cannot be configured. On loopback, TLS would add no protection against a local attacker: any process able to capture the traffic could also read the auth token from the lock file where the plugin stores it.

That reasoning covers loopback only. The interface the server binds to depends on **Accept connections from all network interfaces**, under **Settings → Tools → Claude Code [Beta] → Networking (Advanced)**. Disabled, the server listens on `127.0.0.1` and other hosts cannot reach it. Enabled, the port is reachable from the local network, and network connections carry session traffic and the token in cleartext. The option exists for setups where the CLI cannot use loopback, such as WSL2 with default NAT networking or a remote IDE. Windows has it on by default. Turn it off and restart the IDE unless loopback is unavailable; on WSL2, switch to mirrored networking first.

**Edits.** In `acceptEdits` permission mode, Claude Code may be able to change IDE configuration files that the IDE can execute automatically. This may raise the mode's risk and allow bypassing the permission prompts for Bash execution. Both `acceptEdits` and auto mode approve most edits inside the working directory without asking, except in protected paths, so consider Manual mode for edits. Use trusted prompts only, and know which files Claude Code can modify.